**I thought the Anthropic Python SDK only ran tools that I write as functions. Is computer use off the table there?**

No. The Anthropic Python SDK can run both the computer use tool and the browser use tool, and the way to do so is with the SDK toolsets. Anthropic's guide on the topic is titled "Browser and computer use with the SDK toolsets."

What you have in mind are the tool helpers for your own code: you write a pure Python function, the `@beta_tool` decorator generates its schema from the signature and docstring, and `client.beta.messages.tool_runner` executes it when a response calls it. Use those helpers for custom functions such as a weather lookup, and go to the SDK toolsets for browser use or computer use.